`MissingRequiredClientCapabilityError` and `UnsupportedProtocolVersionError` describe complete JSON-RPC error responses in the Model Context Protocol (MCP) schema, version 2026-07-28. Both inherit `jsonrpc: "2.0"` and an optional `id` of type `RequestId` from `JSONRPCErrorResponse`. Their `error` field combines the `Error` type with a fixed code (-32021 and -32022 respectively) and a structured `data` member that is required.

```ts
interface UnsupportedProtocolVersionError {
  jsonrpc: "2.0";
  id?: RequestId;
  error: Error & {
    code: -32022;
    data: { supported: string[]; requested: string };
  };
}
```